**Q: I inherited a metric named `ttft` in our Claude API service. It means time to first token, so there's only one way to read it, right?**

There are two common readings. Anthropic's latency optimization guidance uses TTFT for the first token of any kind, thinking included. Many developers use the same abbreviation for the first output that comes after thinking, which that guidance calls time to first visible output: the first text or the start of a tool call.

The name of your metric won't settle which one you have. Look at the code or logs and find where the timer stops. The distinction matters when the model thinks first, because the first visible output can then arrive many seconds after the first token.